**Questions and answers: who can tag Claude projects through the Admin API**

*Which organizations can use it?*
The Admin API for project tags, which includes the Update Project Tags endpoint, is in beta for eligible Claude Enterprise organizations.

*Does access mean that any project can be tagged?*
No. Even in an eligible organization, not every project can have tags.

*What credential does a write need?*
Update Project Tags accepts an organization-level Admin API key with the `write:project_tags` scope. Check both properties before scripting against it: the key's level and its scope.

*Which endpoint sets a tag, and which one removes it?*
One endpoint does both: `POST /v1/organizations/apps/projects/{claude_project_id}/tags`. The request describes changes, and the API merges them into the project's existing tags.

*Will my request wipe tags that someone else set?*
Only if it names their keys. Values for tag keys that the request doesn't mention are kept. A request that sets `team` leaves the value of `stage` as it was.

*I tagged a project that was upgraded, and the upgraded project shows no tag. Why?*
Check which ID went into the URL. When a request uses an upgraded project's classic ID, the tag lands on the classic project and stays there. It doesn't carry over to the upgraded project, so the classic ID is the wrong one to send when the upgraded project is the target.